"Introducing Claude Sonnet 4.5 in Amazon Bedrock" is an AWS blog post. In it, AWS introduced the Claude Sonnet 4.5 model on Amazon Bedrock. The post is a further-reading resource for developers who use Claude through Bedrock's `bedrock-runtime` endpoint, and it is available at https://aws.amazon.com/blogs/aws/introducing-claude-sonnet-4-5-in-amazon-bedrock-anthropics-most-intelligent-model-best-for-coding-and-complex-agents/.